The Atlassian gateway, `api.atlassian.com`, is the route Claude Tag uses when an organization requires API tokens with scopes. It replaces the **Jira & Confluence** entry, which can't use such tokens. The admin adds the gateway connector inside a new bundle, a Claude Tag container that holds the connector and is applied to chosen workspaces or channels. A new bundle applies nowhere until places are added, so no channel can use the token before the admin decides where it applies.